Owner provisioning is the Claude Enterprise distribution control through which an Owner uploads a skill, a folder of instructions, scripts, and resources that Claude loads for a task, and it lands in every member's skills list. The provisioned skill arrives enabled by default, and each member can toggle it off for themselves. Adding or removing these skills is limited to Owners and to anyone whose role has Libraries set to "Can manage".